**How to start a computer use project with the Python or TypeScript SDK**

The computer use tool lets Claude see a desktop through screenshots and act on it with mouse and keyboard. These steps lead from an idea to a first working setup.

1. **Confirm the tool fits.** When the whole job happens on webpages, the browser use tool suits it better. With that tool Claude navigates, reads and interacts with pages in a browser environment you supply.

2. **Look at a full working system.** The GitHub repository `anthropics/claude-quickstarts` has a directory named `computer-use-demo`, which holds Anthropic's complete reference implementation built on Docker.

3. **Pick a model.** On the Claude API, the Messages API lists computer use as available for Claude Opus 5.6, 5.5, 5 and 4.8; Claude Sonnet 5.6, 5.5 and 5; Claude Haiku 5.5; Claude Fable 5.2, 5.1 and 5; and Claude Mythos 5.2, 5.1 and 5. The same models are available on Microsoft Foundry hosted on Anthropic and on both the Anthropic managed and Google managed versions of Claude Models on Google Cloud.

4. **Use the SDK's computer toolset.** For `computer_toolset_20260801`, the Python and TypeScript SDKs provide a toolset class, currently in beta. Begin with a driver from a partner or author your own. The loop is run by the SDK, which also runs the approval callback you pass in.

5. **Decide where session data goes.** As a client-side tool, computer use leaves screenshots and files in your environment rather than with Anthropic. Requests to `/v1/messages` with the `computer` toolset or tool are eligible for HIPAA readiness and for zero data retention, the latter with restrictions on Covered Models.